Rafael, a backend engineer, has never picked a permission mode in Claude Code. One morning his terminal session opened before his company's policy had loaded, and it began in a mode he didn't expect. Once settings arrived, the mode changed again.

Both events trace to Claude Code 2.1.326 (November 16, 2026). That release changed terminal and VS Code sessions with no mode set to start in auto mode, not Manual mode, when the organization's policy hasn't loaded. Auto mode is the mode in which a safety check judges actions.

Sessions that start in auto by default were also changed to take a server-managed `defaultMode` once settings load, which accounts for Rafael's second switch. Such a session goes to Manual mode instead if settings fail with no stored copy and the policy either fails or requires Manual.